Amara, a Python developer at a logistics company, has been asked to let Claude query shipment data. Her colleague Leo writes TypeScript. Neither has built this kind of integration, and both learn best by reading working code.

What they need to build is an MCP server, which gives Claude access to a product or data through the Model Context Protocol. The protocol's SDKs contain server implementation examples in both of their languages. Amara can read the Python SDK at github.com/modelcontextprotocol/python-sdk, and Leo can read the TypeScript SDK at github.com/modelcontextprotocol/typescript-sdk. The protocol specification itself is at modelcontextprotocol.io. These resources cover the protocol rather than Claude's client. Claude implements a subset of the MCP specification, with its own callback URL and its own size and timeout limits, so the pair should check their design against those as well.